**Worked example: which turns get a fingerprint under cache diagnostics**

Cache diagnostics, which Anthropic announced as out of beta on the Claude API, exists to show why a prompt cache missed. It works by comparing consecutive requests to find where the prompt prefix, the prompt's leading portion, diverged. One rule governs how requests should be sent: a fingerprint is stored only for a request that includes the `diagnostics` object.

Suppose two developers each run a three-turn conversation with a long prompt, and each hits a cache miss on turn 3.

| Turn | Developer A | Developer B |
|---|---|---|
| 1 | Sends `diagnostics`, with `previous_message_id` set to `null`; fingerprint stored | Omits the object; no fingerprint stored |
| 2 | Sends `diagnostics`; fingerprint stored | Omits the object; no fingerprint stored |
| 3 | Sends `diagnostics`; fingerprint stored | Sends `diagnostics`; fingerprint stored |

Developer A followed Anthropic's guidance, which is to send the object on every turn and to set `previous_message_id` to null on the first. All three of A's requests have a stored fingerprint, including turn 2, the request just before the miss.

Developer B waited until turn 3 to include the object. Only that request has a fingerprint, and nothing was stored for turns 1 and 2. To match the guidance in the next conversation, B would include `diagnostics` from the first turn, with the null `previous_message_id`, and continue to send it on each turn after that.